**Connecting Claude API spans to application traces in C#**

To see a Claude API span within the trace of your own C# service, place the Anthropic SDK call inside a span that your code has already started. The position of the call creates the link. Reading the resulting OpenTelemetry trace from the inside out, the API span sits within the span emitted by the Anthropic C# SDK, and that SDK span sits within yours. Your application's span is therefore the outermost of the three.